Two summaries of a company's disputes disagree, and a legal operations analyst has to work out which record the status figures should be checked against. His department runs the Litigation Counsel Plugin (`litigation-legal` in the anthropics/claude-for-legal GitHub repository).

The file he needs is `matters/_log.yaml`. It is the plugin's ledger, and the plugin's `matters/_README.md` calls it the "source of truth for rollups," meaning the status summaries across the portfolio. Each matter has exactly one row, and the ledger covers all matters, including closed ones. The file is parseable by the plugin's skills, while the narrative written for human readers sits in a separate folder for each matter.

When he compares numbers, he should remember that the ledger holds closed matters while `/portfolio-status` filters them from active rollups by default. Running `/portfolio-status --all` includes them.